A risk manager at a regional bank is putting together a review that spans several kinds of operational risk at once: capital figures, loss modelling, control scoring, what-if scenarios, and exposure from cyber incidents, models and IT systems. She wants to know whether one add-on for Claude covers that whole range.

Pyvar Operational Risk, a plugin listed on the Claude marketplace, provides 44 operational-risk functions. Its listing names the areas as "LDA, AMA, SMA, RCSA, KRI, scenario, BEICF, cyber/model/IT risk". LDA stands for loss distribution approach, which the listing pairs with AMA. SMA appears there as Basel SMA capital, RCSA as scoring, and KRI as breach detection.

She can find the plugin at claude.com/marketplace/plugins/pyvar-operational-risk, where the "Add to Claude" link opens in a new tab.